**Q: How do I keep my API key out of the script while I tinker with Claude Managed Agents locally in Python?**

Construct the client with no arguments. Once you've run `pip install anthropic`, the SDK resolves credentials from your environment: the `ANTHROPIC_API_KEY` variable, the `ANTHROPIC_AUTH_TOKEN` variable, or a profile created by running `ant auth login`.

```python
import anthropic

client = anthropic.Anthropic()
```

That form is preferred for local development, and nothing secret ends up hardcoded in the file. The constructor also accepts a key directly:

```python
client = anthropic.Anthropic(api_key="your-api-key")
```

Save `api_key=` for the case where you have to inject one particular key. For everyday local work, set a variable or log in with the `ant` CLI.